Anthropic's guide "How Anthropic runs large-scale code migrations with Claude Code," published July 16, 2026, explains why teams launch language migrations. The cause it gives is a change in the landscape between a project's initial build and the present. It lists three forms that change can take: a known trade-off has become limiting, a better approach has emerged, or the original ecosystem is shrinking.